"Can I just put the signing code in the app itself?" asks Mei, a student building a Unity language-practice room with Zoom video for a course project. It would save her from writing anything on a server.

The Zoom Plugin, a partner-built Claude plugin in the anthropics/knowledge-work-plugins repository, advises against it. Its Video SDK Unity design guidance says: "Avoid direct credential logic in Unity client."

The plugin's architecture puts that work elsewhere. The Session Manager Script, which sits between the Unity scene and the Zoom Video SDK Unity Wrapper, calls a Token API. The Token API in turn relies on a Server JWT Signer, the server-side component that signs JWTs (JSON Web Tokens). Because signing happens on the server, the Unity client has no need to do it. Mei builds the Token API and the signer on a server, and her Session Manager calls the Token API.